If the last message going into the summary is Claude's answer and the first message held back is the user's next question, the split respects the rule that limits where a history with thinking blocks may be cut. That rule is one of the conditions for kept thinking, which apply when thinking blocks are sent back on a model with preserved thinking. Meeting it settles only the position, since the tail's thinking depends on the other conditions too. This is the cut between a reply and the next `user` message in keep-tail compaction, a Claude Messages API beta.